Claude via AWS AI Factories, Anthropic's offering for running Claude in a customer's own data center on AWS-operated infrastructure, lets customers build agents and applications with Claude Opus, Claude Sonnet, and Claude Haiku models. Claude Fable models are treated differently: Anthropic said that access to them will vary by geography.